`IllegalStateException` is the exception that a builder's `build()` method normally throws in the Anthropic Java SDK when a required body parameter or property of a Claude API request was never set. The following builder has no messages, so `build()` fails:

```java
MessageCreateParams params = MessageCreateParams.builder()
    .maxTokens(1024L)
    .model(Model.CLAUDE_OPUS_5_6)
    .build();
```

Passing `JsonMissing.of()` to a parameter's builder method forcibly omits that parameter, although this works for only some required parameters.